**The sandbox for our Claude agent eval is missing a library that one task imports. A colleague says to leave it because it "makes the test harder". Is that legitimate?**

It depends on whether the gap is deliberate. An obstacle that you placed on purpose can be part of the task design. An accidental gap is a defect, and the two need to be told apart.

Look at the results for that case. If it fails for every variant you compare because the package is missing, it is measuring the environment rather than the system under test. The environment has to supply what the task requires: its dependencies, its fixtures, and services that are reachable. Unless the missing library is an intended obstacle, install it.